The `workflow_run.*` events are how each workflow run reports in Claude Managed Agents. They appear on the session's event stream. A workflow run is the background execution, on the server, of a program that an agent writes under dynamic workflows, the beta feature that Anthropic announced on October 9, 2026, for work that comes in many pieces.